**Q: My Python Agent SDK hook receives a `context` argument. I expected session details in it and a working cancel signal. What's actually there?**

Very little. The `context` passed to hook callbacks in the Python Agent SDK (`claude-agent-sdk`) is a `HookContext`, a `TypedDict` with a single field:

```python
class HookContext(TypedDict):
    signal: Any | None  # Future: abort signal support
```

The `signal` field is marked as being for future abort signal support, so don't build cancellation logic on it. Session details are in the callback's first argument, `input`: every hook input type includes the base fields `session_id`, `transcript_path` and `cwd`.